Every outbound connection at Mei's manufacturing firm passes through a corporate proxy that demands a token, and the token changes frequently. She has been pasting each fresh token into the proxy URL, and it goes stale faster than she can update it.

The Claude Code self-hosted runner, the process that runs cloud sessions inside your network (public beta on Team and Enterprise plans), handles proxies that require a `Proxy-Authorization` header. Mei sets `HTTPS_PROXY` or `HTTP_PROXY` to the proxy's URL as usual. She then adds one of two flags, `--proxy-authorization-command` or `--proxy-authorization-file`, which tells the runner where to read the header value.

Both flags require Claude Code v2.1.238 or later, so she checks the version in her runner image first. Each flag also has an environment variable form.